Microsoft Foundry supports OpenTelemetry tracing for Claude's Messages API, with the status Available on all Claude models. OpenTelemetry is a vendor-neutral standard in which a trace is the full record of one request and a span is one step within it. Managed Agents is not listed as supported for tracing on Microsoft Foundry, which leaves the Messages API as the single API with listed coverage there.